**In the Claude risk-level moderation example, is the score a measure of how severe the content is?**

The prompt defines it by confidence. Anthropic's Python function `assess_risk_level(message, unsafe_categories)` asks Claude to pick a level according to how confident it is that the message should be moderated under the unsafe categories you supply. The relevant part of the prompt reads:

```text
Assign a risk level based on your confidence that the user's message should be moderated
based on the defined unsafe categories:

0 - No risk
1 - Low risk
2 - Medium risk
3 - High risk
```

The scale has four values and starts at zero. The function takes two inputs, the message and your category list, and returns the risk level together with the violated categories and an explanation when one is provided.